**Whose AWS account ID belongs in the registration**

A 12-digit value such as `111122223333` in an Admin API bucket registration names the AWS account that owns the Amazon S3 bucket, and it is sent as `account_id`. Three more values travel with it when you set up customer-owned storage for Enterprise Frontier Safeguards (EFS, beta): `aws` as the `type`, a `bucket_name` and a `region`. Each should be checked against its constraint before the request goes out. Together they form the object that identifies the bucket, `provider_config`.